**Required context for customer personas in Claude**

The required context for building customer personas with Claude has two parts. The first is uploaded customer research files, such as interview transcripts and survey responses. The second is enabled access to live business tools: a CRM (customer relationship management system) like HubSpot, and customer service data from a tool like Intercom. Having both in place lets Claude analyze patterns across all of the data sources together.